**Learning Claude Code features through short lessons**

Someone who wants to find out what Claude Code can do has a hands-on option inside the tool itself: a set of quick, interactive lessons accompanied by animated demos. These lessons are meant for feature discovery, and the command that starts them is `/powerup`. Typing `/` followed by its first letters filters the command menu to help you find it.